**For capacity planning: will an EFS bucket's object count level off once retention kicks in?**

*I'm modeling it as a rolling window on S3.*

A pure rolling window will undercount. With Enterprise Frontier Safeguards (EFS, in beta), some objects stay in a customer-owned Amazon S3 bucket because no lifecycle rule in the setup files deletes them.

Objects under `slab-manifest/` build up, since Anthropic's software never deletes anything under that prefix. Under `slab/`, Anthropic looks through each day's objects for ones to delete, but it does so only for a limited number of days. Any object it hasn't deleted by then remains in the bucket.

Leave these in place while a workspace uses the bucket, and don't add an expiration rule, which would fail Anthropic's daily check.